Searching the Java SDK for a class called "middleware" gives nothing useful to a developer at a transit agency. She needs incident notices that Claude declines to be retried on a different model, as a colleague's Python script already does.

Java names the feature differently: the client-side refusal fallback middleware (beta) is `BetaRefusalFallbackInterceptor`. It takes an ordered fallback list and acts on beta-namespace Create a Message calls. The state comes from `BetaFallbackState.create()` and travels in the request options:

```java
BetaFallbackState state = BetaFallbackState.create();
var builder = RequestOptions.builder().fallbackState(state);
```

Failure handling matches what her colleague sees. In Java, as in Python and TypeScript, an error returned by a non-streaming retry is raised, so the notice service should catch it instead of expecting the next entry to run.